**Applying a product setting to all organizations in Claude for Government**

An agency that wants one product setting to hold across all of its organizations in Claude for Government has a tenant administrator set it once at the tenant level. If organizations should be kept from overriding it, the administrator can also choose to lock it. Both steps take place on the Config page of the tenant admin portal.